**Back in signal range after twenty minutes**

A sailing route planner loses its connection offshore. On reconnecting, it fires a no-output copy of its last Claude request, hoping to restore the discount on the long conversation, yet that call is billed heavily.

The call is a keep-alive request (`max_tokens: 0`), and it can only extend a prompt cache entry that is still alive. Once the 5-minute cache has expired, the next request, keep-alive or ordinary, re-writes the prefix, meaning the repeated start of the request, at the cache write price. That price is 1.25x the input price for the 5-minute duration and 2x for the 1-hour duration. On either duration, a miss bills the whole prefix at the write price instead of the read price.

Refreshes therefore have to leave within 4 minutes of the previous request's start, while the entry still exists.